For a user to see Claude's tokens the moment they arrive, a Python program has to flush its output after each chunk that it prints. The way to do so is adding `flush=True` to the `print` call. The practice applies equally to the async client of the Claude API Python SDK, shown here.

```python
async with async_client.messages.stream(
    model="claude-opus-5-6",
    max_tokens=64000,
    messages=[{"role": "user", "content": "Hello"}]
) as stream:
    async for text in stream.text_stream:
        print(text, end="", flush=True)
```